**I thought Claude Code's PostModelSwitch hook only fires when I run `/model`. It went off when I resumed a session. Why?**

PostModelSwitch (Claude Code v2.1.251 or later) responds to the session's model changing, whoever caused it. Four kinds of change trigger it:

- a switch requested by you or a client
- an automatic model fallback, which changes the session's model
- a setting like `opusplan` entering or leaving plan mode
- Claude Code restoring the model as you resume a session

Your case is the last one. One situation that looks similar does not trigger the hook: a model from a fallback model chain serving a turn. That substitution lasts for a single turn, and the session's model stays the same, so Claude Code skips PostModelSwitch hooks.